**What to drop from streamed content before calling the API again**

After a stream ends early, for instance at `max_tokens` or with an `error` event, an application may send another Claude API request built from what it received. One item has to stay out of it. If a call to a tool with `strict: true` was interrupted partway, the fragment you hold has truncated input and was never closed by `content_block_stop`. That fragment is the open `tool_use` block, and it must be omitted from the new request.